**Q: Is there a checklist for retrofitting prompt caching onto working Claude API code?**

Use five steps, in this order:

1. **Trace prompt assembly.** Find where `system`, `tools` and `messages` are constructed, and identify every input flowing into them.
2. **Classify each input by stability:** never changes, per session, per turn or per request.
3. **Check that rendered order matches stability order.** Caching is a prefix match, so stable content must physically precede volatile content.
4. **Place breakpoints at stability boundaries.** A breakpoint is a `cache_control` marker on a content block.
5. **Audit for silent invalidators,** meaning inputs that alter the prompt's bytes unnoticed, such as a timestamp or a reordered JSON key.

Markers come fourth because they can't compensate for bad ordering.